Suppose two groups in an agency need separate seats, separate spend caps and different product settings in Claude for Government, while still signing in and being provisioned the same way. The unit that fits this need is the organization. Each organization is a workspace with its own users, seats, caps and settings, and all organizations in a tenant share the one sign-in and provisioning setup that the tenant has.